# Design Note: What Counts as an Extra Pass for a Tutoring Solver

A tutoring solver built on Claude Managed Agents (beta) takes one problem at a time and must be accurate. This note sorts candidate accuracy measures by whether they are an extra pass, meaning additional model work that checks, votes on or regenerates the same answer and so raises the cost of every answer.

**Rejected as extra passes.** Client-side second passes are out: a re-check loop, a second session, or a separate model call that reviews the solution or asks for another one. They are to be avoided for the same reason as a roster of checker agents.

**Accepted: checks with no model call.** Application code may test an answer without calling a model, for example by verifying that every quote cited from the course text appears there word for word. An answer that fails can go back to the same session, limited to a few attempts.

**Accepted: strengthening the solver.** The solver gets the documents and tools the problems require. Its `system` prompt tells it to check its own work before it replies. Its effort setting is raised beyond the model's default through `model: {"id": ..., "effort": ...}`. If the solver runs on Claude Mythos 5.2 or Claude Fable 5.2, levels above `high` are used only after a measurement shows a gain.

**Decided separately: an advisor.** An advisor is something the agent consults in the middle of its turn. It is not an extra pass over the finished answer, so adopting one is an independent design choice.